**My identity token sits in a file. How do I hand it to the MCP tunnels provisioning command, and should I also paste the value into a variable as a fallback?**

Use `ANTHROPIC_IDENTITY_TOKEN_FILE` and skip the fallback. `setup init`, the provisioning subcommand for MCP tunnels on Claude Platform (research preview), authenticates through Workload Identity Federation (WIF). It takes the identity token from exactly one of two variables: `ANTHROPIC_IDENTITY_TOKEN_FILE` or `ANTHROPIC_IDENTITY_TOKEN`. They're alternatives, so set one and leave the other unset. The token variable is only part of the WIF configuration. The command also reads `ANTHROPIC_FEDERATION_RULE_ID` and `ANTHROPIC_ORGANIZATION_ID`, plus `ANTHROPIC_WORKSPACE_ID` if you choose to set it.